Setting workspace rate limits, the write operation in Claude's Rate Limits API (part of the Admin API), works with a delay. A `POST` to `/v1/organizations/workspaces/{workspace_id}/rate_limits/{rate_limit_id}` stores or clears overrides, and the change takes effect within about an hour. Until then, traffic from that workspace is still limited by the values that were in place before the update. The operation is not available on Claude Platform on AWS.